A technical writer only wants to move documents in and out of Zoom through the Zoom plugin for Claude. She has no interest in meetings or recordings and asks which permissions the document tools need.

For the Zoom Docs MCP server, the plugin's `zoom-mcp` skill cites the official docs page, which shows two granular scopes for the documented tools:

```text
docs:write:import
docs:read:export
```

The first, `docs:write:import`, is described as "Create a new file by import". The second, `docs:read:export`, is described as "Read file content in Markdown format". One covers writing a new file and the other covers reading an existing one as Markdown. Both scopes also appear in the skill's list of key scopes for the main Zoom MCP server.